Oksana administers the infrastructure for a retailer whose developers built a Claude connector. The developers insist their MCP server never refused anything, yet Claude can't connect, and her infrastructure logs are full of `403 Forbidden` responses.

The mismatch is the clue. When infrastructure logs show `403 Forbidden` responses that the application didn't generate, the likely culprit is the CDN (content delivery network) or WAF (web application firewall) in front of the server, blocking Anthropic's traffic. Claude reaches a connector's server from Anthropic's infrastructure, so those requests meet whatever filtering sits at the edge.

Oksana compares the infrastructure logs with the application's server-side logs to confirm that the application produced none of the `403` responses. She then turns her attention to the CDN and WAF configuration instead of sending the developers back into the MCP server's code.